**Q: What do I actually get inside one of the plays in the AI-native SDLC playbook? Theory, or something my team can carry out?**

Every play in Claude Academy's AI-native SDLC (software development lifecycle) playbook covers the same five things:

- What changes
- Getting started
- Concrete steps for implementation
- Governance considerations
- How you measure whether it worked

So a play includes practical implementation steps and a way to judge the result, along with the explanation of the change. Each play also lists its dependencies under the heading "Prerequisites." A dependency graph illustrates them further: a solid arrow points to the plays that build on a given play, and a dotted arrow means that play helps but is not required.